`earnings-reviewer` is an equity-research template for Claude Managed Agents in Anthropic's `anthropics/financial-services` repository. It starts from an earnings call and filings, moves to a model update, and ends with a note draft. A deployed session is directed by this steering event:

```
Process earnings: <ticker> <period>
```

The template's three leaf workers, which are the subagents its orchestrator calls, are transcript-reader, model-updater and note-writer. Only note-writer holds the `Write` tool.